A developer who wants Claude to answer questions about a report without building chunking or search can pull out the report's full text and send all of it at once:

```
Answer the user's question about the financial document.

<financial_document>
(all text extracted from the report)
</financial_document>
```

Here the `financial_document` tags hold the complete report beneath a one-line instruction. This is the option of including everything in the prompt, the plain counterpart to Retrieval Augmented Generation (RAG), which sends only relevant pieces. It struggles with very long documents, which may not fit and which cost more to process.